**Uploading a file to Claude with a gcloud access token**

The output of `gcloud auth application-default print-access-token` can authenticate a file upload to Claude when it is placed in the `Authorization: Bearer` header. The variables `ANTHROPIC_GOOGLE_CLOUD_PROJECT` and `ANTHROPIC_GOOGLE_CLOUD_WORKSPACE_ID` are inserted into the URL:

```bash
curl https://claude.googleapis.com/v1/projects/$ANTHROPIC_GOOGLE_CLOUD_PROJECT/locations/global/workspaces/$ANTHROPIC_GOOGLE_CLOUD_WORKSPACE_ID/invoke/v1/files \
    -H 'Content-Type: multipart/form-data' \
    -H 'anthropic-version: 2026-10-21' \
    -H "Authorization: Bearer $(gcloud auth application-default print-access-token)" \
    -F 'file=@/path/to/file'
```

That request is the Google Cloud (Anthropic managed) version of Upload File, a beta Files method of the Claude API.